**Q: If a customer's problem already has a known workaround, I'd keep it in support. Does the customer-escalation skill in Anthropic's customer-support plugin agree?**

It does. According to the skill's "Handle in Support When" criteria, an issue should be handled in support rather than escalated in five cases:

- It has a documented solution or known workaround.
- It is a configuration or setup issue that support can resolve.
- The customer needs guidance or training rather than a fix.
- It is a known limitation with a documented alternative.
- Previous similar tickets were resolved at the support level.

The customer-escalation skill tells Claude to consult these criteria, alongside its list of reasons to escalate, in the first step of its workflow to confirm whether escalation is warranted.